**Does an organization need HIPAA-ready Claude?**

One question settles the matter: will protected health information (PHI) be processed through Claude? The organizations subject to HIPAA that face this question include hospitals, clinics, physicians, and other healthcare providers. Insurers, health plans, healthcare data processors, business associates handling PHI for a covered entity, and other HIPAA-regulated entities face it too. When the answer is yes, the organization needs a Business Associate Agreement (BAA) and the product designed for these groups, the HIPAA-ready offering on a Claude Enterprise plan.